**Is there a way for three of us to hand Claude one task in Slack without setting up a whole channel?**

Yes. Anthropic's Claude changelog announced on October 2, 2026 that Claude Tag now works in Slack group DMs. A group DM lets a few people share a task with Claude, and nobody has to create a channel first. In the illustration that accompanied the announcement, a group DM holds Mila, Theo and Claude; Theo asks @Claude for an offsite agenda, and Claude replies with a draft. The announcement was marked Beta and listed Slack as the surface, with Team and Enterprise as the account types.